The S&P Global Plugin in Anthropic's anthropics/financial-services repository offers its skills as starting points. Its README encourages firms to adapt the prompts, outputs and workflows to their own processes, templates and data needs. The skills are provided as-is, and generated outputs and data are not guaranteed to be correct. The README states in bold: "Always verify outputs generated by an LLM for correctness."